**I got stuck partway through working on a contribution to the Claude Cookbooks and I'm not sure who to ask. Where do people go for help?**

The contributing guide for the anthropics/claude-cookbooks repository names two places under "Getting Help". One is the repository's GitHub Issues page at github.com/anthropics/claude-cookbooks/issues. The other is the Anthropic Discord at anthropic.com/discord. Security problems are handled separately: the same Claude Cookbooks guide asks that those be reported privately to security@anthropic.com.